**How to take creative from upload to a paused campaign with Lena**

Lena, the Claude marketplace plugin by Extuitive, bulk-uploads ad creative and builds Meta (Facebook and Instagram) campaigns from an AI agent. The steps below follow the capabilities its listing describes. The listing names the tools without documenting their parameters, so they are placed here by what their names indicate.

1. **Get the files in.** Upload the assets yourself, or send a one-time upload link to a client or production partner. Either way, the files land in your shared library and ad account, ready to publish. Upload-related tools include `create_upload_batch`, `complete_upload`, `create_upload_share_link`, `get_upload_share_link` and `get_upload_content`.

2. **Combine versions of the same creative.** When one creative exists in multiple aspect ratios, those versions can be grouped into one ad. The tool with the matching name is `group_aspect_ratio_variants`.

3. **Decide whom to reach.** Lena can search targeting, estimate reach and create custom audiences. The tool list includes `estimate_meta_reach` and `create_meta_custom_audience`.

4. **Build the campaign structure.** Lena creates campaigns, ad sets, ad creatives and ads. The creation tools are `create_meta_campaign`, `create_meta_adset`, `create_meta_adcreatives` and `create_meta_ads`.

5. **Review the result.** According to the listing, every ad lands paused, ready to review, so look over what was built while it is still paused.